Igor Ostrovsky, CTO of Augment Code, spoke about infrastructure reliability in Anthropic's case study on the company's use of Claude on Google Cloud. He said, "Google's core cloud services are stable—no networking or DNS issues. With Google Cloud, we can adapt quickly to changes." The case study adds that Augment's implementation uses several Google Cloud services for model experimentation.